A ticketing company keeps its storefront in PHP and its back-office services in C#. Both teams copied snake_case names such as `allowed_domains` from a Python example while configuring a venue-info agent's web tools, and neither finds those spellings in its SDK.

Claude Managed Agents (beta header `managed-agents-2026-04-01`) spells these fields by language. The Java and PHP SDKs use camelCase: `allowedDomains` and `blockedDomains` for a tool's site lists, `allowedHosts` for a `limited` cloud environment's host list, `userLocation` for localizing `web_search`, and `maxContentTokens` for capping `web_fetch` content.

The C# and Go SDKs use PascalCase: `AllowedDomains`, `BlockedDomains`, `AllowedHosts`, `UserLocation` and `MaxContentTokens`. In those two languages, the agent toolset's `configs` array of per-tool entries is also capitalized, as `Configs`. So the storefront team writes `blockedDomains` where the back-office team writes `BlockedDomains`.